**Q: Which skill ships with Sales Analytics Agent, and what topics does it handle?**

The skill is named salesforce-ask. It comes with Sales Analytics Agent, a plugin on the Claude marketplace, and its job is to guide Salesforce pipeline reviews. Its description says to use it for:

- Salesforce MCP or CLI setup
- exports
- deals and demos
- slippage
- bookings and renewals
- win rates
- activity

The skill therefore covers both getting connected to Salesforce and working through the sales questions that come up in a review. A question about renewals or win rates falls within its stated scope, and so does help with setting up the CLI. The salesforce-ask skill only reads, although the Salesforce server included with the plugin can also create, update and delete records that your account can edit.